**`{ truncated: N }` in MCP app payloads**

`{ truncated: N }` is the marker that an MCP app server should add to its tool-result payload when it has had to cut rows, according to the payload-budgeting reference of the `build-mcp-app` skill in Anthropic's mcp-server-dev plugin. Row truncation is the last resort for staying under a self-imposed cap of about 130KB, used after column pruning. With the marker present, the widget, which is the interactive UI rendered inline in chat, can label its data as truncated.